**What is a Cowork plugin, physically? What files would I see if I opened one up?**

Anthropic's create-cowork-plugin skill defines a plugin as a self-contained directory that extends Claude's capabilities with skills, agents, hooks and MCP server integrations. The layout it gives is this:

```
plugin-name/
├── .claude-plugin/
│   └── plugin.json
├── skills/
│   └── skill-name/
│       ├── SKILL.md
│       └── references/
├── agents/
├── .mcp.json
└── README.md
```

The file `plugin.json` is the plugin manifest. Each subdirectory of `skills/` holds one skill, with a `SKILL.md` and a `references/` folder. Subagent definitions go in `agents/` as `.md` files, MCP server definitions go in `.mcp.json`, and `README.md` documents the plugin.